**Subdomain pages load, the apex domain comes back empty, and no error was raised at session start. The environment has only a wildcard entry. What did I miss?**

You're missing the bare domain in `allowed_hosts`. When a Claude Managed Agents (beta) web tool lists `example.com` in `allowed_domains` and the `limited` environment lists only `*.example.com`, the session-creation check treats `example.com` as falling within the wildcard and lets the session through. The tool still returns nothing from `example.com` itself. For a site plus all its subdomains, list both forms, as in this Python SDK call:

```python
environment = client.beta.environments.create(
    name="docs-agent",
    config={
        "type": "cloud",
        "networking": {
            "type": "limited",
            "allowed_hosts": ["example.com", "*.example.com"],
        },
    },
)
```

If the agent doesn't need every subdomain, drop the wildcard and name exact hosts.